**Q: When usage could belong to both a person and an API key, who gets the credit if I group by actor? And why do I see several rows with a null actor?**

With `group_by[]=actor` on the Claude API's beta endpoint `GET /v1/organizations/analytics/usage`, `group.actor` follows a fixed priority. It is the user if one is attributed, otherwise the service account, otherwise the federated (cloud-platform) identity, and otherwise the API key. In your case the person wins.

Null shows up in three situations. The usage may have no attributable identity. You may be reading as a member who can see only some workspaces, in which case users' and federated identities' usage has a null actor. Finally, distinct identities that the server cannot render also read null, and each one gets its own row, which can explain multiple null rows.